**`workflow_run_open` on an agent update**

`workflow_run_open` comes back with a 400 when `sessions.update()` tries to change the `agent` of a Claude Managed Agents session (beta) that has any dynamic workflow run open. A run is a job the agent spread across threads, and a paused one counts as open. Sending `user.interrupt` won't lift the block, since an interrupt ends no run. Either ask the agent to stop its runs or wait until every run has sent `workflow_run.status_ended`, keeping in mind that a paused run might not end by itself.